A genealogy site turns a customer's records into a book-length family history. Claude gets as far as the great-grandparents' emigration, hits the length limit halfway through a sentence, and stops. Running the request again produces a new history, when the customer wants the remainder of the first one.

Resumable Messages, a beta feature of the Claude API, fits this problem. It allows a single assistant turn to stretch across several requests. When a long response pauses, the API can hand back a resumption token, and a later request that carries the token lets Claude pick up at the point where it stopped instead of starting over. The site turns it on with the `anthropic-beta` header value `resumption-2026-10-08` and `"resumption": {"type": "enabled"}`, on a supported model such as `claude-opus-5-6`. The feature is meant for long responses, so a short one might come back without a token.